**We set up Claude Code server-managed settings, but Claude Tag in our Slack channels doesn't seem to follow them. Is something misconfigured?**

Nothing is broken on your end. Server-managed settings, the Claude Code configuration a Team or Enterprise Owner defines in the claude.ai admin console, are not delivered to sessions that run on an organization service key. Such a key isn't tied to any member of the organization.

Claude Tag sessions in Slack channels are one example of this case, which explains why your policy doesn't show up there. The same holds for any other Claude Code session authenticated with an organization service key.